**Finding a service or implementing a feature in the Zoom Windows SDK**

Navigating the services of the Zoom Meeting SDK for Windows calls for a guide that runs 4 levels deep, and the zoom-meeting-sdk-windows skill provides one named Singleton Hierarchy. A developer asking "How do I implement [feature]?" needs the universal implementation pattern instead, which the skill sets out in SDK Architecture Pattern. Together these make up the Concepts group in the document index of this skill from Anthropic's knowledge-work-plugins repository.